**Q: I help answer developer questions on my team, and people building Zoom Apps keep getting tangled up over login. What guidance does the Zoom plugin for Claude give for handling those questions?**

The plugin's Zoom Apps SDK skill addresses this under "Auth Confusion" in its checklist "Forum-Derived Top Questions (Zoom Apps)". It records two common asks: "Do I use OAuth redirects?" and "How does In-Client OAuth work?"

Its answer pattern has two parts. First, explain In-Client OAuth (PKCE) along with the required scopes. Second, differentiate In-Client OAuth from REST API OAuth flows. Scopes also appear among the checklist's ask-first routing questions, as part of the Marketplace configuration alongside the domain allowlist and required capabilities.